**Pruning integrations by headcount**

A fashion wholesaler wants to switch off connectors that few people use. Its developer knows that counting for Cowork cloud sessions (those in Anthropic-managed environments) changes in late 2026, so he plans to use only later dates and trust the results.

Some Claude Enterprise Analytics API connector numbers can be low on any date:

- `distinct_session_connector_used_count` in connector usage can leave out many cloud sessions, in both `cowork_metrics` and `chat_cowork_unified_metrics.sessions`.
- `distinct_connectors_used_count` in user activity, and each connector's `distinct_user_count` and `unclassified_call_count` in connector usage, can be low if the organization uses customer-managed encryption keys. The same holds under some other data-handling restrictions.

To learn whether such a restriction applies to the organization, he should ask its Anthropic account team. A low count in these fields is not enough evidence to retire a connector.